**Asking follow-up questions without a shared session store**

Dana runs several copies of her team's MCP (Model Context Protocol) server behind a load balancer. When a tool needs a follow-up answer, the reply can land on a different copy, so she planned a shared database of half-finished calls.

Multi Round-Trip Requests (MRTR), introduced in the MCP 2026-07-28 specification, lets a server ask for more information without maintaining server-side state. The server responds with an `InputRequiredResult` and encodes whatever context it needs into the `requestState` field. The client echoes that value back when it retries.

The first request and the retry are completely independent, so whichever instance handles the retry needs only what the retry contains. Neither shared storage nor stateful load balancing is required. Dana must still treat incoming `requestState` as attacker-controlled, and state that may be consumed only once needs server-side enforcement.